# Surprises after install, and the setting behind each one

Each entry pairs something an operator of self-hosted Claude Managed Agents on Kubernetes might observe with its likely origin.

**"A session came back after two quiet weeks and its files were missing."** Check whether `cma-values.yaml` was copied from the Amazon EKS file in `kubernetes/chart/examples/`. That folder in the release archive holds a full values file for every kind of cluster, and the EKS example deletes a session's files after 7 idle days.

**"The sandbox chart installed, but `helm upgrade` is refused."** On GKE 1.36.3-gke.1767000 or later, Helm 4.0.0 through 4.1.0 can cause this. Avoid that range.

**"Sandboxes won't start on an AKS pool we just added."** In `closed` or `gateway` egress mode, a sandbox that reaches LocalDNS, a per-node DNS proxy, does not start, and Azure Kubernetes Service (AKS) might have switched LocalDNS on by itself. Every pool that can host sandboxes or the egress gateway needs it off. Creating pools with `--localdns-config ./localdns.json` on `az aks nodepool add` prevents this, where the file is Microsoft's LocalDNS configuration template with the top-level `mode` set to `Disabled`.

**"Running commands died while we disabled LocalDNS."** That is expected. When the test in the release archive's documentation shows LocalDNS on, this command fixes an existing pool by reimaging its nodes, which stops running commands and preserves `/workspace` files:

```bash
az aks nodepool update --resource-group my-group --cluster-name my-cluster --name mypool \
  --localdns-config ./localdns.json
```

**"Our sandboxes share the node's kernel."** They are running under `runc`. EKS, AKS and generic clusters can use it when their nodes cannot run gVisor or Kata, and it gives the sandboxes less isolation.